An HTTP 400 from the beta Claude Code Managed Settings API call `GET /v1/organizations/claude_code/managed_settings/rbac_group_default`, available only to Claude Enterprise organizations, may carry an endpoint-specific code. Besides handling the general HTTP errors, which any method can return, a client inspects `error.details.error_code` in the response body. The two codes defined there for this endpoint are `cmek_key_disabled` and `cmek_feature_unsupported`.